**Q: Do we have to adopt every skill in the Claude commerce blueprint, or can we begin with a few?**

A few is fine. Anthropic's guidance for its commerce agent blueprint is to start with the skills that match your surface and leave the rest. Skills are the capabilities listed for each agent, such as customer care for the customer-facing consumer agent or promotions for the internal merchant agent. The blueprint's setup flow walks a team through three things: where the agents run, which systems they connect to, and which workflows the team wants to change.